Every Monday a warehouse supervisor opens the shipping report, waits a long time for it to load, and then finds figures from days earlier. Occasionally a chart shows a message about a usage limit instead of data. He cannot tell whether these are one problem or several.

The skill `data-studio-freshness-and-performance` diagnoses Data Studio reports that are stale, slow, or quota-limited, which matches all three of his complaints. It is part of Data Studio Skills - Automations.app, a plugin in the Claude marketplace for Google Data Studio (formerly Looker Studio) dashboards. The method is isolation. The skill separates four possible causes: source lag (the underlying data arriving late), caching, query cost, and chart load. Looking at each on its own shows which one lies behind a given symptom. To use it, he goes to the plugin's listing and chooses "Add to Claude".